**Q: New to this notebook. How do I run the compile step in the Claude Cookbook guide "Content policy enforcement with Claude," and what comes back?**

Call the guide's Python helper with the policy text, the extraction schema and the context schema:

```python
compiled, attempts = compile_policies(policies, schema, context_schema)
for a in attempts:
    status = "clean" if not a["problems"] else json.dumps(a["problems"])
    print(f"round {a['round']}: {status}")
```

Two values are returned. `compiled` is the ruleset, holding `rules` (the machine-checkable conditions), `derived_fields` (model-judged fields that the compiler needed) and `uncompilable` (clauses that couldn't be compiled). `attempts` is the history of the repair loop: each entry records its `round` and the `problems` that the validator found. The notebook needs Python 3.10+ and `ANTHROPIC_API_KEY`, since it makes real API calls.